**What 720p and 1366×768 offer in Claude Sonnet 5 computer use**

720p and 1366×768 are the two lower-cost image resolutions suggested for computer use on Claude Sonnet 5, the capability that lets the model perform tasks on a computer from images it receives. Both still deliver strong performance. They are intended for workloads that are particularly sensitive to cost. By comparison, 1080p is the resolution that Anthropic's internal testing identified as a good balance of performance and cost.